**Caching prompts while streaming from Python: first release**

Caching prompts for the Claude API and streaming responses with that caching both became supported in the Anthropic Python SDK on 2024-08-14. The feature was in beta at the time, and its streaming helpers shipped together with it in the client. The release that added the prompt caching beta was version 0.34.0.